**Q: Our data is full of LOINC and RxNorm codes. I assumed the FHIR skill for Claude Code only knows resource schemas and nothing about terminologies. Is that right?**

No, coding systems are included. The FHIR Developer agent skill for Claude Code covers three healthcare coding systems: LOINC, SNOMED CT and RxNorm. Both of the systems you mention are on that list, and SNOMED CT is the third. This coverage is one part of the skill's specialized knowledge of the HL7 FHIR R4 standard for healthcare data exchange. It sits alongside resource structures, the cardinality rules for required and optional fields, RESTful API patterns and validation implementation patterns.